**Q: When I list memories from my backend, should I match on the full `/mnt/memory/...` path that the agent used?**

No, the listing in Anthropic's example dropped the mount prefix. A Claude Managed Agents memory store (public beta) is mounted in the agent's environment as a directory under `/mnt/memory/`, and the agent's file tools use that full path.

In the Claude Cookbook example of April 24, 2026, the agent wrote to `/mnt/memory/shopper-preferences/preferences.md`. The application then listed the store with the Python SDK:

```python
page = client.beta.memory_stores.memories.list(store.id, view="full")
for memory in page.data:
    if memory.type == "memory":
        print(f"=== {memory.path} ===")
```

The same file appeared as `=== /preferences.md ===`. Its `path` was `/preferences.md`, with no `/mnt/memory/shopper-preferences` in front of it.